The on-demand diagnostics tool in the Claude Code VS Code extension was added in version 2.1.285 on September 29, 2026. It lets Claude, working in the extension's panel, read the errors and warnings currently listed in VS Code's Problems panel. Claude can do this at any time, not only right after it edits a file.